A Model Context Protocol (MCP) server that runs as a subprocess over the stdio transport has a place for its log lines: debug details, informational messages and error reports can all be written as UTF-8 strings to `stderr`. Because ordinary logs travel there alongside real errors, specification version 2026-07-28 says a client SHOULD NOT treat output on that stream as evidence of a failure. Capturing, forwarding or ignoring it are all permitted choices for the client.